**We're a private company that sells to agencies. Can we buy Claude through Carahsoft the way they do?**

No. Anthropic states that commercial entities are not able to procure Claude via Carahsoft. That channel serves government buyers. A government entity has two purchasing options, and both are open to it: buying directly from Anthropic, or buying through Carahsoft, which resells and distributes Claude. Anthropic can sell directly, go through Carahsoft, or do both. Government buyers who use Carahsoft can reach Claude on the GSA Multiple Award Schedule and on cooperative contracts such as NASPO ValuePoint and OMNIA Partners. As a commercial company, you would need a purchasing route other than Carahsoft.